**An empty field that lets strangers in**

Nadia, a consultant setting up Google Cloud access for a client's Claude deployment in Slack, saves the workload identity provider with the condition box left blank. Google raises no complaint, so she assumes the setup is complete.

It is not safe yet. Google doesn't require an attribute condition on a provider, and nothing checks for it. Every Claude Tag organization's tokens come from the same issuer, `https://identity.anthropic.com/agents`, so without a condition, agents of every other Claude Tag organization can authenticate to the client's pool.

The condition on `assertion.sub` is the subject check that every Claude Tag connection type needs. At a minimum, Nadia adds the prefix form, which accepts only her client's agents:

```text
assertion.sub.startsWith("wimse://identity.anthropic.com/org/<your organization ID>/agent/")
```